**Exactly one audience when your app authenticates as a client**

A JWT with two audiences doesn't meet the rule for client authentication at `auth.claude.com`, even if one of them is correct. In Linked billing, a beta feature of Claude Platform OAuth, the token that authenticates your app there must carry a single audience. Open the app's **Client authentication** tab, copy the **Expected audience**, and have your own identity provider issue a JWT for that value only. This token is called the client assertion, and its place is the file whose path is in `CLIENT_ASSERTION_FILE`.